The system prompt for a hostel chain's nightly review summarizer spells out the whole job, so the developer expected it to begin as soon as it was instantiated. He creates the session, waits ten minutes, and finds no summary.

Nothing is broken. In Claude Managed Agents (beta), a session is an agent instance within an environment, and it behaves as a state machine that tracks progress. Events are what drive execution. A session created without `initial_events` is registered but starts no work until it receives a user event. He has two fixes. He can send a `user.message` event after creation, with `client.beta.sessions.events.send` in Python. Or he can put that message in the `initial_events` array of the create request, where a non-empty list starts the agent loop in the same call and the session is created directly in the `running` status.